**Generating long reports through Claude's Messages API keeps ending in a 504. What's the recommended way around it?**

Switch those calls to the streaming Messages API, which is the approach to use for long-running Messages API requests. A 504 `timeout_error` means that the request timed out while it was being processed.

Your logs may hold more timeouts than the 504 count suggests. The Claude API returns `timeout_error` with other status codes too, for example a 500 when a request reaches the server's time limit before the response starts. Count by error type to see them all.

Streaming changes error handling: an error can occur after the API has returned a 200, and the SDK doesn't retry an error in a stream.